# Side by side: two Python calls that the operator pays for

Under Linked billing (Claude Platform OAuth, beta), an operator can cover the cost of a linked customer's Claude API request. The Python SDK has two ways to write that request. Both run as the operator service account, whose federation settings the client reads from environment variables.

Version A omits `billing_policy`:

```python
import anthropic

client = anthropic.Anthropic()

message = client.messages.create(
    model="claude-opus-5-6",
    max_tokens=1024,
    messages=[{"role": "user", "content": "Hello, Claude"}],
    user_profile_id="uprof_01HV9Z",
)
```

Version B names the payer:

```python
import anthropic

client = anthropic.Anthropic()

message = client.beta.messages.create(
    model="claude-opus-5-6",
    max_tokens=1024,
    messages=[{"role": "user", "content": "Hello, Claude"}],
    betas=["user-profiles-billing-2026-10-01"],
    user_profile_id="uprof_01HV9Z",
    billing_policy={"type": "billing_policy", "bill_to": "self"},
)
```

| | Version A | Version B |
| --- | --- | --- |
| Method | `client.messages.create` | `client.beta.messages.create` |
| `billing_policy` | Absent | `bill_to` is `"self"` |
| `user-profiles-billing-2026-10-01` header | Optional | Required |
| Customer's user profile ID | Sent | Sent |
| Payer | Operator | Operator |

The profile ID stays in both versions. The SDK turns `user_profile_id` into the `anthropic-user-profile-id` header, which makes the request count in that profile's usage no matter who pays. Paying for a request therefore changes the `billing_policy` field and leaves the profile parameter alone.

What decides the beta header is the presence of `billing_policy`. Version A has none, so the header can be left off and the non-beta method works. Version B sends the field, and setting it to `"self"` requires the header even though the operator pays in both cases.

One exception covers both columns. Anthropic can limit an organization to billing customers, and for such an organization the Claude API refuses either call with `linked_billing_required`. Switching from one version to the other doesn't avoid that refusal; the organization must bill the customer.